**Does adding `anthropic.` make any Claude model work on Bedrock?**

*A teammate told me Bedrock just wants `anthropic.` in front of the model name. So I can prefix Claude Sonnet 5.6 or Claude Fable 5.2 and be done? This is PHP.*

Your teammate is right about the prefix, but it only applies to models that the client offers. With `MantleClient`, the Amazon Bedrock client in the Anthropic PHP SDK, Claude Opus 5.5 is requested like this:

```php
$message = $client->messages->create(
    model: 'anthropic.claude-opus-5-5',
    maxTokens: 16000,
    messages: [
        ['role' => 'user', 'content' => 'Name three uses for baking soda.'],
    ],
);
```

Four models aren't on this client: Claude Opus 5.6, Claude Sonnet 5.6, Claude Fable 5.2 and Claude Mythos 5.2. Both of the models you named are in that group, so prefixing their IDs won't give you access through `MantleClient`.